User friendliness is the reason Anthropic gives for pointing learners toward a spreadsheet edition of its prompt engineering course for Claude. The recommendation appears in the README of the Prompt Engineering Interactive Tutorial in the GitHub repository anthropics/courses, which prefers that edition and supplies a link. The recommended edition runs on Google Sheets and relies on Anthropic's extension called Claude for Sheets.